A permission rule like `Bash(npm run test *)`, a block of JSON, a full sentence, or a Slack thread link with `?` and `&` in it can all reach the scripts of a Claude Code self-hosted environment (public beta, Team and Enterprise plans). A shell would act on some of those characters if they were expanded bare. For that reason, the wrapper script and the `command` hook should put quotes around each runner-supplied variable, as in `"${CLAUDE_CODE_REMOTE_SLACK_THREAD_URL:-}"`, and forward their arguments in the quoted form `"$@"`:

```bash
exec "$CLAUDE_RUNNER_CLAUDE_BIN" "$@"
```